**Q: Writing a nightly cleanup job for stored files on Claude via Google Cloud. It enumerates files, inspects each, and removes stale ones. Which permissions does it touch?**

Three of the four file permissions. On Claude Models on Google Cloud (Anthropic managed), the job's steps map like this:

- Enumerating with `GET /v1/files` needs `files.list`.
- Inspecting with `GET /v1/files/{file_id}`, or downloading with `GET /v1/files/{file_id}/content`, needs `files.get`.
- Removing with `DELETE /v1/files/{file_id}` needs `files.delete`.

The fourth, `files.create`, authorizes uploads through `POST /v1/files`. All three predefined roles (Admin, User and Viewer) include `files.list` and `files.get`. Only `roles/claude.admin` and `roles/claude.user` include `files.create` and `files.delete`. The delete step therefore rules out `roles/claude.viewer`, and `roles/claude.user` is the narrowest predefined role that runs the whole job.